A screenwriting app edits conversation history that includes the model's thinking blocks, and it is deployed across several clouds. Its developer wants one table in the codebase saying where the related controls exist and where each request must carry the opt-in.

The feature is thinking block-binding controls, made up of `thinking.block_binding` and `input_transformations`. It is in beta under one name, `thinking-binding-controls-2026-08-01`, on the Claude API, Claude Platform on AWS, Amazon Bedrock and Vertex AI. Microsoft Foundry is unconfirmed, meaning support has not been verified either way.

Placement differs by route. Claude in Amazon Bedrock takes the name in the `anthropic-beta` header, and Vertex AI takes it in the `anthropic-beta` HTTP header too. Bedrock's InvokeModel API takes it in the `anthropic_beta` body field instead. The header form reads:

```
anthropic-beta: thinking-binding-controls-2026-08-01
```